**When a proxy wants the API key in a different header**

Some proxies or gateways in front of the Claude API expect the key in `X-Api-Key`, whereas `ant` puts it in `Authorization`. Switching takes two steps on the latest `ant` version. One supplies the key as a custom header line, `X-Api-Key: <key>`. The other stops the `Authorization` header from going out alongside it, which means unsetting both `ANTHROPIC_API_KEY` and `ANTHROPIC_AUTH_TOKEN`. The custom line belongs in the `ANTHROPIC_CUSTOM_HEADERS` environment variable.